No separate streaming method is needed when a Claude Messages API request includes tools. In the Python SDK, describe each tool with a `name`, a `description` and an `input_schema`, collect the definitions in a list, and pass that list with a `tool_choice`. Here `claude-opus-5` receives a weather tool that requires a `location` string, and the call goes through the ordinary text-streaming helper, `client.messages.stream()`:

```python
client = anthropic.Anthropic()

tools = [{
    "name": "get_weather",
    "description": "Get the current weather in a given location",
    "input_schema": {
        "type": "object",
        "properties": {"location": {"type": "string"}},
        "required": ["location"],
    },
}]

with client.messages.stream(
    model="claude-opus-5",
    max_tokens=1024,
    tools=tools,
    tool_choice={"type": "any"},
    messages=[{"role": "user", "content": "What is the weather like in San Francisco?"}],
) as stream:
    for text in stream.text_stream:
        print(text, end="", flush=True)
```